Noor has started writing her own relay script to sit between her Agent SDK agents and the outside world, and the feature list keeps growing. Building a custom proxy is a valid choice for Claude Code and Agent SDK deployments, but four existing ones may already cover her needs.

Envoy Proxy is production-grade and has a `credential_injector` filter for adding auth headers. mitmproxy is a TLS-terminating proxy, suited to inspecting and modifying HTTPS traffic. Squid is a caching proxy with access control lists. LiteLLM is an LLM gateway that offers credential injection and rate limiting.

If her main goal is to add auth headers in production, Envoy matches it. If she has to see inside HTTPS requests, mitmproxy does that. Whichever she picks should run outside the agent's security boundary, so that the agent never sees the credentials.